# How to have Claude Tag join every new incident channel

Claude Tag, which brings Claude into Slack, can join channels by name. These steps cover a team that opens a public channel starting with `inc-` for each incident. You must be an Owner of the Claude organization to edit the patterns or the bundles on a row.

1. Under **Claude's access > Channels**, open the **Slack** page, or one workspace's page. On the **Advanced** tab, find the **Auto-join channels** table in the **Channels** group.
2. Select **Add pattern** and enter `inc-*`. Write it in lowercase. The `*` stands for any run of characters, while `?` would stand for exactly one. Each row is one pattern of up to 80 characters, and the table holds up to 50.
3. Decide whether the row carries bundles, which belong to your organization and hold credentials. Bundles on a row attach in every matching channel Claude is in. A row without any is marked **Auto-join only**, and Claude joins matching channels in either case.
4. Check the **Enable Claude Tag** switch that covers new channels. A pattern doesn't turn Claude on, and Claude doesn't join while that switch is off. A new channel has no setting of its own, so it follows its workspace or, if the workspace has no setting, the **Slack** page.
5. Invite Claude by hand to incident channels that already exist and to private ones. Auto-join acts only on public channels, when they are created or renamed.

If you keep Claude off elsewhere and want it in one incident channel, invite it there and turn on **Enable Claude Tag in this channel** on that channel's page.